# Runbook: the restricted runner pool in Claude Tag resets and removals

A restricted runner pool is one of the settings that an organization owner manages in claude.ai. It surfaces differently in two Claude Tag API operations on a Slack channel. The API is in beta and limited to Claude Enterprise organizations.

## During a reset

A reset clears each of the channel's settings and keeps its sessions and memory.

1. Clear every setting apart from a reply mode, which can't be cleared.
2. On `runner_pool_restricted`, drop the environment setting from the request and send it again.
3. Check whether Claude is on. The channel now inherits that state.
4. If the channel's own Claude Tag Bundle attachments should go as well, detach each Bundle. The reset leaves them attached.

An operator can finish this path through the API.

## During a removal

Certain owner-managed settings, the restricted runner pool among them, make the request remove nothing and return `400` with no `error_code`. Escalate: an organization owner has to be asked to remove the channel in claude.ai.

Three detours don't help:

- **Turning Claude off.** The block applies whether Claude is on or off.
- **Relying on the compliance exception.** An organization with a restricted compliance configuration, such as zero data retention, can't turn Claude off through the API, so its removals succeed even with Claude on. That exception doesn't lift this block, nor the one for group direct messages, which also return `400` with no `error_code`.
- **Stripping plugins, skills or channel managers.** None of them prevents a removal in the first place.